**Why does shutdown order matter? When I upgrade self-hosted Claude Managed Agents, everything goes down anyway.**

Order decides whether you lose data. Sandboxes can hold memory store files that they haven't saved yet. If the server isn't running when the sandboxes stop, those unsaved files are lost. So stop the sandboxes first, with the server still up.

On Kubernetes, that means draining sessions, stopping the dispatcher (which manages sandboxes), ending the sandbox pods, and only then stopping the servers. On Docker Compose, you stop the sandboxes and leave the rest of the stack running for the database backup.

For scheduling, the maintenance window starts when you begin stopping running work. Preparing the new release happens before it.